**`client.beta.agents.update` with three `None` values**

`client.beta.agents.update` is the Python SDK method that changes an agent in Claude Managed Agents (beta). In this call, where `agent` is an existing agent, `None` appears three times with three effects:

```python
cleared_agent = client.beta.agents.update(
    agent.id,
    description=None,
    metadata={"team": None},
    multiagent={"type": "multiagent_20261001", "workflows": None},
)

print(f"Description: {cleared_agent.description}")
```

The first clears the description. The second deletes the `team` key from `metadata`. The third resets `workflows` to its default, which turns dynamic workflows on.